**My understanding is that deleting Zoom cloud recordings over the API is all or nothing per meeting. Is there really no way to drop just one file?**

That understanding is mistaken, because a single file can be deleted. The REST API recordings reference of the Zoom plugin in Anthropic's knowledge-work-plugins repository lists two delete endpoints. The first deletes a meeting's recordings:

```bash
DELETE /meetings/{meetingId}/recordings
```

The second adds a recording ID to the path and deletes a single recording file:

```bash
DELETE /meetings/{meetingId}/recordings/{recordingId}
```

The trailing `{recordingId}` segment is the only difference between the paths, so check it before sending the request. The reference names `recording:write` as the scope for deleting recordings.